**Q: I just installed the law-student plugin. What options does the study-plan command take?**

`/law-student:study-plan` in Anthropic's claude-for-legal repository has four modes, each chosen with a flag: `--build`, `--update`, `--status` and `--cram`. The skill lists `--build` as the default, and it produces a fresh plan, which is what a new user needs first:

```
/law-student:study-plan --build
```

Once a plan exists in `study-plan.yaml`, the skill routes to `--update` by default, which adjusts the plan from the log of your completed sessions. Use `--status` to see what is coming up and how your scores are trending. The last flag, `--cram`, forces the skill's cram mode, which prioritizes high-yield topics over full coverage.